**Q: Will Claude Code tell me before my Enterprise Admin Console sign-in runs out? I also have `claude -p` jobs that I'd rather not see break.**

It will, starting one week ahead. Claude Code 2.1.347 (December 14, 2026) added a warning during the last 7 days before an Enterprise Admin Console sign-in expires. It appears in three places:

- at startup
- on stderr in `claude -p`
- as a date in the output of `claude auth status`

For your `claude -p` jobs, stderr is the stream to watch, so make sure they don't discard it. To look up the date yourself in those final days, run:

```
claude auth status
```